# Questions and answers: restyling the Claude Code transcript from a mod

**Which parts of the conversation can a Claude Code mod change?**
A mod filters its JavaScript `ui.render` hook on a render site, a named place in the interface. Messages are `UserMessage` and `AssistantMessage`. For tool calls, `ToolUse` is the call's row, `ToolResult` is its result, and `ToolGroup` is a collapsed set of calls. `CommandOutput` is the row printed by a command, and `AgentRow` is the agent panel's row for a subagent or teammate.

**Do those hooks work outside the terminal?**
Both message sites and the tool call sites work in the terminal, the Desktop app, and the VS Code extension, as do `Pane`, `AbovePrompt`, `AskUserQuestion`, and `Spinner`. `CommandOutput` and `AgentRow` aren't on that list, so look up where they are raised.

**Is a hook needed to change how messages look in the Desktop app?**
For message bubbles and font, no hook is needed. A theme can style the messages there.

**How does a mod adjust one detail and keep the rest?**
It calls `next` with a copied event and altered `props`. On the spinner, with `calls` counted by another hook:

```javascript
on('ui.render', { component: 'Spinner' }, async ($, e, next) => {
  return next({ ...e, props: { ...e.props, suffix: ' · tool calls: ' + calls + '…' } })
})
```

The result is `Thinking · tool calls: 2…`, with the animation and the word intact.

**What does `next(e)` hand back at these sites?**
It returns `{ type: 'engine', ref }`, which refers to Claude Code's own drawing, unless a later-running mod returned its own tree. The hook can return that value directly or set it inside a `Box` next to its own elements. Changing what the drawing contains is done by passing different props to `next`.